Who decides which tabs exist when Claude operates a browser through the Claude API? Your application does: it runs the browser for the browser use tool (`browser_toolset_20260801`) and is the authority on open tabs, which Claude addresses by `tab_id`. The application reports that state as structured data, and the API converts the tab list and any download entries among the state changes into the text that reaches Claude. The structured report, which is never passed to Claude as is, is a content block of type `browser_state`, with fields `tabs` and `state_changes`.